**We budgeted for a translation step in front of our Claude support chatbot, plus a translated copy per market. How many languages can it handle without all that?**

Over 200. Claude's multilingual capabilities let it hold support conversations in more than 200 languages, and it does so without a separate chatbot for each language and without an extensive translation process for each one. That makes your per-market copies worth reconsidering before you build them. Anthropic lists a need for scalable multilingual support as one of its considerations for choosing Claude over other LLMs for customer support chat, alongside natural conversation and handling of open-ended queries.